To send Claude Desktop on third-party (3P) logs to an S3 bucket instead of a folder, first give the OpenTelemetry Collector credentials with write access to that bucket, and restrict read access to the people who analyze the files. In the configuration, `unique_key_func_name: uuidv7` ensures that no two files get the same name. The S3 exporter is defined as `awss3/claude` and joins any exporters already in the logs pipeline:

```yaml
exporters:
  awss3/claude:
    s3uploader:
      region: <region>
      s3_bucket: <bucket-name>
      s3_prefix: desktop
      unique_key_func_name: uuidv7  # no two files get the same name
    marshaler: otlp_json
service:
  pipelines:
    logs:
      receivers: [otlp]
      exporters: [awss3/claude]  # plus your existing exporters
```